In an uplift, which is a same-stack upgrade, the code-modernization plugin's live progress pane sets each module against the baseline. The baseline is what the tests did on the old runtime. A module reads *matches baseline* when every test that passed there still passes and none is missing. It reads *worse than baseline* when it has more failures than it had before. Failures that were already in the baseline are not called worse.